`user_profiles.update` in the Anthropic Python SDK takes a Claude Platform user profile's `uprof_` ID plus the fields to change. The call below does two things to the profile whose ID is in `profile_id`. Setting `account_status` inside `external_user_details` marks the account as suspended, and the empty string in `metadata` deletes the `trial_cohort` key.

```python
client = anthropic.Anthropic()

profile = client.user_profiles.update(
    profile_id,
    external_user_details={"account_status": "suspended"},
    metadata={"trial_cohort": ""},
)

print(profile)
```